An appliance maker's support bot, written in Java, sends a long product manual with each question and hands warranty-lookup results back to Claude. The engineer expects separate packages for text pieces, tool exchanges and caching, and loses time guessing at their names.

No guessing is needed. In the Anthropic Java SDK, the non-beta classes for content blocks (the individual pieces of a message) sit next to the cache marker in `com.anthropic.models.messages`:

```java
import com.anthropic.models.messages.TextBlockParam;
import com.anthropic.models.messages.ContentBlockParam;
import com.anthropic.models.messages.ToolUseBlockParam;
import com.anthropic.models.messages.ToolResultBlockParam;
import com.anthropic.models.messages.CacheControlEphemeral;
```

`CacheControlEphemeral` is the class used to mark a block as cached, which suits the repeated manual. The tool use and tool result classes cover the warranty exchange. All five belong to the package that `client.messages()` uses, so they match the bot's non-beta calls.